**Q: I'm new to Claude Code. Can I keep the shell commands it runs away from the rest of my disk and network, or is that already happening?**

It's available but off by default. The `sandbox` setting isolates the Bash commands Claude runs from your filesystem and network. Because the setting starts out unset, `sandbox.enabled` is `false` until you turn it on:

```json
{
  "sandbox": {
    "enabled": true
  }
}
```

From there, the `filesystem`, `network`, and `credentials` sub-objects let you narrow or widen what sandboxed commands can touch. The sandbox runs on macOS, Linux, and WSL2. The `sandbox` object can go in any settings file: user, project, local, or managed, though `enabled` has limits in project and local settings.